**Q: I manage a handful of customer accounts, and I judge their health by whichever dashboard I happened to open last. Can Claude give me one verdict per account?**

Yes. Account tracking is a Sales use case for Claude Cowork that does this. Cowork weighs four inputs for an account: its usage data, its support tickets, its NPS survey responses and its success plan, which holds the goals agreed with the customer. From those it writes an account health summary. The summary rates the account green, yellow or red and names two actions to take this week, so you get both a status and your next moves.